Each Monday a restaurant group's area manager combines sales files from four locations into one spreadsheet, and she wonders whether the job is worth delegating. Three items in Austin Lau's Claude Cowork checklist, from his June 3, 2026 article for Anthropic, apply directly. First, more than one thing should go in: multiple files, a whole folder, or a file plus connectors, which link Claude to apps. With only one input, chat probably handles it fine for the most part, though Lau says to experiment anyway. Second, a deliverable should come out, such as a doc, a deck, a spreadsheet or a CSV. Third, one-offs are fine, but Lau calls recurring tasks the sweet spot, because they can be scheduled in Claude Cowork to run before the user is even at their desk.